**Q: What scopes cover the Zoom Rooms location structure, and are location settings under the same ones?**

They are separate. Zoom's granular OAuth scopes name the location structure `location_hierarchy` and the settings `location_settings`, and each has a read scope and an update scope. The Zoom plugin in Anthropic's knowledge-work-plugins repository lists them this way:

| Endpoint | Scope before the suffix |
|---|---|
| Get Zoom Room location structure | `zoom_rooms:read:location_hierarchy` |
| Update Zoom Rooms location structure | `zoom_rooms:update:location_hierarchy` |
| Get location settings | `zoom_rooms:read:location_settings` |
| Update location settings | `zoom_rooms:update:location_settings` |

Every one of these ends in `:admin` or `:master`, so a complete scope looks like `zoom_rooms:update:location_hierarchy:master`. The endpoint titles say "structure" while the scope strings say "hierarchy".